A security engineer at a software consultancy loads Claude organization events into Splunk, where they sit apart from login, VPN and laptop records. She wants one timeline per person and device.

Each `Activity` object from the Compliance API Activity Feed has fields that join against events already in a security information and event management (SIEM) system, whether Splunk, Datadog, Microsoft Sentinel, Cribl or similar:

- `actor.user_id` matches the identity provider's stable user identifier.
- `actor.email_address` matches directory email when a stable ID is unavailable.
- `actor.ip_address` matches network, VPN and endpoint logs.
- `actor.user_agent` matches endpoint and device inventory, and the client app that made the request.
- `created_at` supports time-window correlation across any source.

For her VPN records she joins on `actor.ip_address` and narrows by `created_at`. Actor fields vary by actor type, so her parser checks `actor.type` before reading them.